A freelance web developer wants a morning summary of her team's Slack channels and GitHub pull requests, and she assumes she will need to rent a small server to keep a bot alive overnight. With the Daily brief quickstart (`managed-agents/daily-brief` in the anthropics/claude-quickstarts GitHub repository), she does not. The project is a scheduled deployment on Claude Managed Agents rather than an app, so it contains no long-running process. A cron schedule starts a session, and the agent reads its sources and posts one short brief to a Slack channel.

She needs two tools: the `ant` CLI at version 2.0 or later, which applies the project's resource files, and `jq`. An older `ant` is not enough; one symptom is that `ant apply` cannot tell what kind of resource `vault.yaml` is.